**Q: What does the diligence-issue-extraction skill look for on successor liability?**

In the corporate-legal plugin of Anthropic's claude-for-legal repository, the skill tells Claude to flag five things about liabilities that could pass to the buyer:

- Pending or threatened tort and products-liability claims.
- Environmental matters and cleanup obligations.
- Bulk-sale or fraudulent-transfer exposure, which turns on whether the seller is retaining enough assets to pay its remaining creditors.
- The seller's post-closing dissolution plan, because, in the skill's words, "if seller dissolves, plaintiffs chase the buyer."
- Whether the purchase agreement has an assumed/excluded-liabilities schedule that actually covers the known exposures.